**Seeing which skills get used in Slack channels**

An organization that attaches skills for Claude in its Slack channels may want to know which of those skills are actually in use. On October 26, 2026, Anthropic's changelog introduced a beta feature that answers this question by counting how often each attached skill is run. That feature is a new view inside Claude Tag analytics, and its name is the Skills view.